**Q: I've written shell command hooks for Claude Code before. Do I need to learn a new output format for Agent SDK callbacks?**

You don't. Claude Agent SDK callback hooks use the same JSON output format as Claude Code shell command hooks. The part of the return value that controls the current operation is `hookSpecificOutput`, and the fields that belong inside it depend on the event type. `PreToolUse` takes `permissionDecision`, for instance, while `PostToolUse` takes `additionalContext`. A Python `PreToolUse` callback that denies a call looks like this:

```python
async def deny_call(input_data, tool_use_id, context):
    return {
        "hookSpecificOutput": {
            "hookEventName": input_data["hook_event_name"],
            "permissionDecision": "deny",
            "permissionDecisionReason": "Not allowed here",
        }
    }
```

Top-level fields such as `systemMessage` go beside `hookSpecificOutput`, not inside it.